**Q: Something seems broken in my `ant` CLI install. When I run a list command, an interactive view opens instead of printed results. Do I need to reinstall?**

No reinstall is needed, because that view is the default. List commands in the `ant` CLI, the command-line tool for the Claude API, open an interactive explorer when they run in a terminal. Pass `--format auto` to override the explorer and get the output printed. For example, this prints the text of the agent's messages in a Claude Managed Agents session:

```bash
ant beta:sessions:events list \
  --session-id session_01JZCh78XvmxJjiXVy3oSi7K \
  --type agent.message \
  --transform 'content.0.text' \
  --raw-output \
  --format auto
```